**Q: New to the Claude API. Does a wordier answer really take longer, and does thinking count?**

Yes to both. The model writes output tokens one at a time, so every token it doesn't write shortens time to last token (TTLT), the time it takes to get the entire final response. Thinking tokens count too.

Suppose your application needs only a decision on an insurance claim and a one-line reason. Each paragraph of explanation around those two items is time the user shouldn't need to wait. To cut it, you can prompt for a shorter answer by describing the shape you want, or use structured outputs, which constrain the response to a JSON schema.